Getting a GitHub pull request's review state into the Claude Code footer depends on supplying a credential that matches where your remote points. On a GitHub host that is neither github.com nor the one named in `GH_HOST`, the single option is logging in:

```bash
gh auth login --hostname <host>
```

For a GitHub Enterprise host named in `GH_HOST`, that login works, as do `GH_ENTERPRISE_TOKEN` and `GITHUB_ENTERPRISE_TOKEN`. A github.com remote accepts the token stored by plain `gh auth login`, or one from `GH_TOKEN` or `GITHUB_TOKEN`.